**Under what policy does Anthropic keep the Agent Skills I upload? And does data from running them get different treatment?**

Both fall under the same policy. Skill definitions and Skill execution data are retained according to Anthropic's standard data retention policy.

The reason is that Agent Skills, the feature that packages instructions, metadata and optional resources for Claude to use, is not covered by zero data retention (ZDR) arrangements. Having a ZDR arrangement therefore doesn't change how this data is handled. The definition of a Skill and the data from executing it both still follow standard retention, since the feature is not ZDR-eligible.